**Q: I'm new to this. If I run `/research-equity` from the LSEG plugin, I assume I have to specify both a ticker and a time period or it won't work. Is that right?**

Only the ticker is required. In the LSEG Financial Analytics Plugin, the `/research-equity` command instructs Claude to start by asking the user for three things. The first is the ticker symbol, which is mandatory and should be in IBES ticker format, for example AAPL, MSFT or VOD. The second is the forward period of interest, which is optional and defaults to the next 2 fiscal years. The third is any specific focus areas, such as earnings, revenue or dividends. The workflow then moves on to gathering consensus estimates.